The 8am MyCase plugin for Claude, which connects to 8am's MyCase legal practice management software, lists creation tools beyond those for cases. They include `create_call`, `create_client`, `create_client_note`, `create_company`, `create_company_note`, `create_custom_field`, `create_custom_field_options`, `create_document`, `create_document_version`, `create_event` and `create_expense`. The plugin's listing says that adding and updating records through Claude is available on the Advanced MyCase plan.